**The key details step for Azure Key Vault: three entries and a blank**

The key details step, reached while adding a customer-managed encryption key (CMEK) from Azure Key Vault, asks for **Vault URI**, **Key name** and **Tenant ID**. All three come from Azure; the `uri` and `tenantId` values are copied during the vault check with `az keyvault show`. A fourth field, **Client ID**, gets no input. The rule is identical in the Claude Console for Claude Platform and in claude.ai for Claude Enterprise.